A surprising result or a gap catches a scientist's attention, and an AI proposes what might explain it. The scientist discards the weak proposals and contributes knowledge that only they have. Next the AI makes the case against the explanation the scientist likes best, after which the scientist picks the question to pursue. This sequence is an illustration from Claude Academy's AI Fluency for Scientists beta course and is not a finding of Anthropic's report on researchers' use of Claude.